Kenji maintains a React Native app for a cooking school whose students join Zoom classes from several countries. He passes a preferred tongue into the meeting code on Android and wants to know at which step that value is actually picked up.

The partner-built Zoom plugin for Claude, in the GitHub repository anthropics/knowledge-work-plugins, has Android setup notes for the React Native Meeting SDK. They state, as an observed setup detail, that the `language` setting is consumed by the native bridge during `updateMeetingSetting`. The native bridge is the layer that connects React Native code to the native Android side.

That tells Kenji where to look: `updateMeetingSetting` is the point at which the bridge reads `language`, so he traces the value through that step. The same notes advise always verifying against the app's React Native/Gradle/Kotlin compatibility matrix.